**I'd like to alert when our External Storage bucket breaks. I assume I can just watch the health flag that Anthropic's Terraform provider exposes?**

That flag is not meant for monitoring. The `anthropic_beta_external_storage` resource has a read-only boolean named `healthy` in three places: `status.active.healthy`, `status.available.healthy` and `status.draining.healthy`. In each, it says only whether the bucket passed its latest recorded check.

The provider's documentation gives a warning with it: "It can stay `true` after the bucket stops working, so don't use it for monitoring." An alert built on `healthy` could stay quiet while the bucket is broken. Treat the value as a record of a past result, and read the neighboring `last_checked_at` attribute to see when that check ran.